**Q: I'm not a programmer and only recently opened a terminal for the first time. Will skill-creator bury me in jargon?**

It is written to avoid that. The `skill-creator` skill, part of anthropics/claude-plugins-official, expects users with a wide range of familiarity with coding jargon, so it tells Claude to pay attention to context cues when deciding how to phrase things.

It gives Claude some defaults. The words "evaluation" and "benchmark" are considered borderline but OK. For "JSON" and "assertion", Claude should see serious cues that you know what they mean before using them without explanation. When in doubt, Claude is free to explain a term briefly or add a short definition.